**Q: Suppose I misremember a statute number or a deadline while configuring the litigation-legal plugin. Does it get saved as I said it?**

Not without a check, where one is possible. The cold-start-interview skill (anthropics/claude-for-legal) tells Claude to sanity-check user-stated rule citations, statute numbers, case names, deadlines, thresholds, jurisdictions and registration numbers, when it can, before writing them into the configuration. If your statement conflicts with Claude's understanding or with something you pasted, Claude is to raise it: "You said the threshold is X; my understanding is Y — can you confirm which goes in the profile? `[premise flagged — verify]`" You confirm which version is recorded. The skill's reason is that a wrong fact written into CLAUDE.md, the practice profile file, propagates into every future output.